Diego builds a virtual open-house page for a real-estate agency. He wants to start a video tour inside a page element, react when a visitor is connected or the tour ends, and shut everything down when the page changes.

The Zoom Video SDK UI Toolkit, Zoom's prebuilt video interface, handles this with two core methods, as listed in the Zoom plugin's `ui-toolkit/web` skill. Both take the `container`, the element where the interface renders:

```javascript
uitoolkit.joinSession(container, config);
uitoolkit.closeSession(container);
```

Two event listeners report on the session, and each has a matching `off` method:

```javascript
uitoolkit.onSessionJoined(callback);
uitoolkit.onSessionClosed(callback);
uitoolkit.offSessionJoined(callback);
uitoolkit.offSessionClosed(callback);
```

Diego calls `joinSession` with a `config` holding the token, session name, user name and features. He registers `onSessionJoined` and `onSessionClosed` callbacks for the start and end of the tour, and calls `closeSession` on cleanup, as the skill's React example does when its effect is torn down.